A nonprofit that wants to run its volunteer program more professionally, and to be able to grow it, needs written role descriptions, an onboarding process, templates for communicating with volunteers and tools for tracking them. Claude can produce all of these. The Claude Academy walkthrough that covers this work is titled "Create a volunteer management system"; it is filed under Operations, uses Claude as the tool and is estimated at roughly 15 minutes.